**More code, more commits, quicker merges**

More code written, more frequent commits and faster merges are three engineering effects Anthropic reports for one of its customers. A commit records a set of code changes, and a merge brings those changes into the company's environment. The teams in question work at Travelers, whose use of Claude and Claude Code is described in an Anthropic customer case study.